Priya has finished an email tool written for the Model Context Protocol (MCP) and is filling in the file that describes it for the MCP Registry. She wonders whether she can skip the release number. She cannot: an MCP server MUST define a version string in the top-level `version` field of `server.json`, next to fields such as `$schema`, `name`, `title`, `description` and `packages`.

```json
{
  "$schema": "https://static.modelcontextprotocol.io/schemas/2025-12-11/server.schema.json",
  "name": "io.github.username/email-integration-mcp",
  "title": "Email Integration",
  "description": "Send emails and manage email accounts",
  "version": "1.0.0",
  "packages": [
    {
      "registryType": "npm",
      "identifier": "@username/email-integration-mcp",
      "version": "1.0.0",
      "transport": { "type": "stdio" }
    }
  ]
}
```

The first `version` belongs to the server, and the one inside `packages` belongs to the npm package. Priya should pick the value carefully, because the registry, which is in preview, does not let her edit it after publication.